Nate Parrott, the Anthropic product designer who built Claude Design, first tried to get design work out of Claude with a text-based approach, since Claude Code runs in the terminal, where everything is text. He copied output into Claude, added screenshots and asked, "Here's a feature we want to add. Why don't you design it?" He says the results weren't good. For a month or so afterward he kept searching, as a side project, for ways to improve Claude's design output.